**Order of parts for a Claude prompt built around a sample output?**

Four parts work well, in this sequence. Open with the role and the task. Next comes the input, wrapped in XML tags. Then write "Output following this example format:" and paste a sample structure. Close by naming the real items that the format should be applied to.

```text
As a Product Review Analyst AI, your task is to summarize customer reviews. Here is our review data:
<data>
{{DATA}}
</data>

Output following this example format:

<product>
  <name>Sample Kettle</name>
  <summary>A 40-word summary.</summary>
  <complaints>- Bullet points</complaints>
</product>

Now, analyze TrailLamp and DeskFan using this format.
```

`{{DATA}}` marks the spot where your own content is substituted. The layout follows Anthropic's market-intelligence example for getting consistent output from Claude.